**Which Notion plugin skill handles meeting notes, and which organizes information**

Processing meeting notes and organizing information are separate tasks, and the Notion plugin for Claude Code has a specialized skill for each. For meeting notes, the skill is Meeting Intelligence. When the goal is to organize information, the matching skill is Knowledge Capture. Both come from the Notion Cookbook and belong to the plugin's set of four skills.